**Plan: thinking on for the first request, off for the cheap follow-ups that just hand back tool output. Each request is independent, right?**

Not inside a tool loop. The Claude API treats the loop as one assistant turn, however many requests it takes, and the turn ends only when Claude gives its full response. A user message holding tool results continues that turn.

```text
User:      What's the weather in Paris?
Assistant: [thinking] [tool_use: get_weather]
User:      [tool_result: 20°C, sunny]
Assistant: [thinking] [text: It's 20°C and sunny in Paris.]
```

Those two requests form a single turn, and a turn runs with one thinking setting. Keep `thinking` the same for your follow-ups, let Claude finish, and change the parameter for the next turn.